Order matters during disaster recovery for self-hosted Claude Managed Agents: pausing comes before starting any server. The reason is that timed agent jobs which were paused or archived since the backup return to their earlier state once the data is restored, and they may begin running again. Treat pausing the restored scheduled deployments as a step that sits between restoring the backup and bringing a server up.